`client.beta.memory_stores.*` calls in the Claude Python SDK carry the `agent-memory-2026-07-22` beta header automatically, so the developer sets nothing by hand. That header covers memory stores, the public beta feature of Claude Managed Agents that keeps small text documents across sessions. A second header, `managed-agents-2026-04-01`, should not be added to these calls: a memory store request that arrives with both is answered with a 400.

```python
store = client.beta.memory_stores.create(
    name="User Preferences",
    description="Per-user preferences and project context.",
)
```